Two founders of a recipe app are writing setup notes so both can call the Claude API from a terminal. One uses a Mac and manages her tools with Homebrew. The other runs Linux, and a contractor joining next month works in Windows Subsystem for Linux (WSL).

They all need `ant`, Anthropic's CLI, which can sign a developer in and run API examples from the command line. One curl command installs it on macOS, Linux, or WSL, so it covers all three people:

```bash
curl -fsSL https://platform.claude.com/install/ant.sh | sh
```

On macOS there is also a Homebrew route, which suits the first founder's habits:

```bash
brew install anthropics/tap/ant
```

After either install, `ant auth login` signs the developer in, which is the recommended way to authenticate for local development.